Turning off thinking, the Messages API option that makes Claude answer with no up-front reasoning, is supported on ten models. Their IDs are `claude-opus-5`, `claude-sonnet-5-5`, `claude-sonnet-5`, `claude-haiku-5-5`, `claude-haiku-4-5-20251001`, `claude-opus-4-8`, `claude-opus-4-7`, `claude-opus-4-6`, `claude-sonnet-4-6` and `claude-opus-4-5-20251101`. The request sets `thinking.type` to whichever off value the chosen model accepts.